A founder building a messaging assistant needs criteria for picking a model provider and doesn't want to rely on benchmark tables alone. ChatPlace's selection process, described in Anthropic's case study, is one example. ChatPlace, which builds AI tools for Instagram creators, tested multiple providers before settling on Claude Opus, Sonnet and Haiku. Its decision came down to three capabilities: conversational authenticity, multi-step workflow execution and context across long sessions. According to the case study, other models lost context mid-sequence in agentic workflows, meaning chains of steps the model carries out, or degraded over long conversations, while Claude held across all three. The versions it went on to run were Claude Sonnet 4.6, Claude Haiku 4.5 and Claude Opus 4.7.